**Q: New to provider development here. What do I need on my machine before I can work on the Anthropic Terraform provider, and how do I know whether my Go is recent enough?**

You need two tools: Go and the Terraform CLI. Go can be installed manually from https://go.dev/doc/install, and the Terraform CLI is available at https://developer.hashicorp.com/terraform/install. For the version question, open `go.mod` in the anthropics/terraform-provider-anthropic repository and find the `go` directive. The version written there is the minimum Go version for developing the provider. CONTRIBUTING.md points to that directive and does not state a number itself, so compare your installed Go against what `go.mod` says in your checkout.